# Worked example: porting a report agent to self-hosted Claude Managed Agents

A team runs an agent on the hosted Claude Managed Agents service that reads an uploaded spreadsheet and builds a slide deck. The agent names the prebuilt `xlsx` and `pptx` skills. The client defines a session outcome, calls Dreams, and relies on a workload authorization grant signed by Anthropic. The team installs a self-hosted server on Kubernetes and ports each piece.

**Skills.** The server refuses the agent, since it names prebuilt skills. The same would happen with `docx` or `pdf`. The team takes the source of both skills from https://github.com/anthropics/skills, uploads each one as a custom skill, and has the agent use those.

**The spreadsheet.** The upload isn't possible at first, because the Files API needs a server setting. After setup, one step remains: on Kubernetes, sandboxes receive files only once copying is turned on as well. The team notes two lasting limits. Clients can't download uploads, and workers that the team starts itself don't get files.

**The task.** Defining the session outcome returns a `400` error, because outcomes aren't available when self-hosting. The team writes what the deck should contain into a `user.message` event.

**Dreams.** These requests come back with a `404` error. The feature isn't available on the server, so the team deletes the calls from the client.

**Authorization.** Anthropic-signed grants don't exist here, because a self-hosted server acts as its own token issuer. The team configures the server to sign a token for each agent.